**Agent Skills discovery for cloud-hosted and sandboxed agents**

Discovery is the step in which an agent finds the available Agent Skills at session startup, and it is the step that changes for cloud-hosted and sandboxed agents. An agent running in a container or on a remote server has no access to the user's local filesystem, so how it obtains skills depends on their scope: project-level, user-level, organization-level or built-in. After the skills are available to the agent, parsing, disclosure and activation work the same way as they do for a locally running agent.